`estimated_overage_spend` is a response field of Get Project Usage (`GET /v1/organizations/analytics/projects`, a beta Claude API endpoint for Claude Enterprise with the `read:analytics` scope). It is a decimal string in the minor unit of `currency`, cents for USD. Each member's daily post-discount, pre-credit metered overage spend is allocated across that member's projects in proportion to the list price of their sessions' requests in each. Date-range rollup mode returns the window's sum. It is an estimate, not a billing number, omits usage outside a project, and is null when spend reporting is not enabled or spend data is temporarily unavailable.